An IT lead at a logistics firm faces the same question whenever a new language model comes out: should the company switch? Public leaderboard scores describe general ability, and she wants to know how a model handles the work that her business does.

NRI's practice addresses this kind of question. According to the description of its Code w/ Claude 2026 session, NRI runs continuous model evaluations from a business perspective, across industries and business types. These evaluations go beyond standard LLM benchmarks, the general tests used to compare large language models. The stated purpose is to give clients the right model for each release. The session's title, "How NRI picks models with business-task benchmarks: A continuous eval loop for enterprise adoption", describes the method as a loop, meaning that the evaluation is repeated as an ongoing process.